The Civitatis plugin for Claude, which is used to search, plan and book tours and activities worldwide, provides seven tools. Its Claude marketplace listing gives their names in this order:

- add-to-cart
- check-availability
- check-availability-batch
- get-activity-detail
- list-activities
- search-activities
- suggest-itinerary